# Questions Nonprofit Leaders Ask About Writing an AI Policy with Claude

**Is there a guided example to follow?**
Yes. "Generate an AI policy" is a Claude Academy use case with an estimated time of 15 minutes. It walks through creating an AI usage policy, meaning the rules for how an organization uses AI tools, that is tailored to a nonprofit's mission and its need to protect beneficiaries. Data privacy, appropriate use cases, staff guidelines and ethical considerations are all covered.

**Do we need to hire a consultant?**
A comprehensive AI governance policy can be created without expensive consultants. Claude contributes research into regulatory requirements and nonprofit-specific considerations, and you contribute your understanding of the organization's mission and values.

**Does that mean we can skip the lawyer too?**
No. Legal counsel should review the policy before board adoption to make sure it satisfies your jurisdiction's requirements.

**Which laws does the draft account for?**
It deals with common considerations, HIPAA for health information being one. Because compliance differs significantly by location, ask Claude to research your own state or country with a question like "What AI-related regulations apply to nonprofits in [your state/region]?" Counsel's review comes after that research.

**Must every employee work from the complete policy?**
Staff in different roles need different amounts of detail, and Claude can write condensed versions on request. Program staff can receive a one-page summary centered on beneficiary data protection. The development team can receive guidelines for donor communications and prospect research.